`vimInsertModeRemaps` is the Claude Code setting for mapping a two-key INSERT-mode sequence, such as `jj`, to Escape in vim mode. It is the place to make this kind of change because vim keys aren't remappable through the keybindings file, `~/.claude/keybindings.json`. Vim mode itself is enabled with the Editor mode setting in `/config` and works independently of keybindings.